**`inputRequests` in a `tasks/result` response**

`inputRequests` is a map of named requests that the server returns from `tasks/result` when a Task awaits input. Model Context Protocol proposal SEP-2322 (Multi Round-Trip Requests, created 2026-02-03) shows it beside `"resultType": "input_required"`, with the `taskId` in `_meta`:

```json
{
  "id": 3,
  "jsonrpc": "2.0",
  "result": {
    "resultType": "input_required",
    "inputRequests": {
      "echo_input": {
        "method": "elicitation/create",
        "params": {
          "mode": "form",
          "message": "Please provide the input string to echo back",
          "requestedSchema": {
            "type": "object",
            "properties": {
              "input": { "type": "string" }
            },
            "required": ["input"]
          }
        }
      }
    }
  },
  "_meta": {
    "io.modelcontextprotocol/related-task": {
      "taskId": "echo_dc792e24-01b5-4c0a-abcb-0559848ca3c5"
    }
  }
}
```

The SEP is a Final historical record, and the current MCP specification is authoritative.